Picture an agent whose token count crosses its limit just as Claude asks to run a search tool. Summarizing at that instant fails: the Claude API rejects the request, since the newest `assistant` turn ends in a tool call that has no results yet. The agent needs to send that turn's tool results first and request the summary afterward. This ordering is one of the requirements of on-demand compaction, the beta feature turned on with `compact-2026-09-04` and requested through the `compaction` parameter.